**Q: Which tool choice modes does Claude Fable 5.2 accept? I want to guarantee that my `get_invoice` tool runs.**

Tool choice can't give you that guarantee on this model. Claude Fable 5.2 and Claude Mythos 5.2 accept two of the four modes:

| Tool choice | Result |
|---|---|
| `{type: "auto"}` | Supported, and the default |
| `{type: "none"}` | Supported |
| `{type: "any"}` | 400 error |
| `{type: "tool", name: "..."}` | 400 error |

The last two force a tool call, and forced calls are what these models reject. Sending `{type: "tool", name: "get_invoice"}` would therefore fail with a 400. The restriction isn't new: Claude Fable 5.1 behaves the same way, so code that already runs there has nothing to change on this point.